**In our MCP server we tag every failure as "error" because I assumed that's the top level. Is there anything more severe?**

Three levels sit above it. In Model Context Protocol (MCP) logging, `error` is for error conditions such as a failed operation. Next comes `critical`, for critical conditions like the failure of a system component. Above that, `alert` means action must be taken immediately, for instance when data corruption is detected. The most severe level is `emergency`, which signals that the system is unusable, as in a complete system failure. A single failed operation stays at `error`, while detected corruption belongs at `alert`. Logging is deprecated as of MCP protocol version `2026-07-28`, so existing servers SHOULD migrate to `stderr` (stdio transports) or OpenTelemetry.